**Worked example: three verdicts from the end of a RAG evaluation run**

The Level 2 summary indexing pipeline in the Claude Cookbook's Retrieval Augmented Generation (RAG) guide (July 2, 2024) was evaluated end to end on 100 questions. Claude 3 Haiku wrote the answers and Claude 3.5 Sonnet compared each with a reference. The recorded run finished in about 8 minutes 37 seconds, roughly 5 seconds per question. Three late verdicts show how the judge reasoned.

**A longer answer: true.** The reference said that the temperature parameter controls the randomness of a model's generation. The generated answer said the same and went on to describe higher and lower temperatures. The judge held that the detail supplemented the core concept.

**A shorter answer: true.** The reference listed two ways to specify an Anthropic API key: set the `ANTHROPIC_API_KEY` environment variable, or pass the key through the `api_key` parameter when initializing the client. A related question established that the client defaults to the environment variable when no key is passed. The generated answer was more concise than the reference but named both methods, so it passed.

Together these cases show grading on substance. Phrasing and length could differ as long as all critical information was present and nothing contradicted the reference.

**A longer answer: false.** This answer matched the reference on the multimodal cookbook and the API reference documentation, then added a third point about a developer community. The judge called the addition unverified and chose to be conservative, although it found no direct contradiction.

The first and third cases both contain extra material and received opposite verdicts, so Claude 3.5 Sonnet's handling of added detail in this run was inconsistent.